**Q: When I describe fields in the prompt for a `to_json` tool, do I have to write them in JSON Schema syntax?**

You don't. With the flexible extraction technique from the Claude Academy course "Claude with Amazon Bedrock", `to_json` is a generic tool that accepts any object, and the prompt to Claude lists each desired field in a short form: a name, a type, and a comment describing the field. One line from the course's example:

```
"topics": List[str] # List of topics mentioned in the article
```

Here `"topics"` is the name, `List[str]` is the type, and the text after `#` explains what belongs in the field. A plain string field follows the same pattern, as in `"author": str # author of the article`.